**Task completion latency**

Task completion latency, as defined in Anthropic's commerce agents guide of September 2, 2026, is the sum, over model turns, of time to last token plus tool processing. The definition yields three levers: fewer turns, faster tools and faster tokens. The last is pulled by choosing the model and its configuration through a sweep of the eval suite. These levers sometimes compete with one another, so the quantity to minimize is the sum and not any single one of them.